**Shop by Razorpay: how many tools, and their names?**

Fourteen. Shop by Razorpay, Razorpay's listing on the Claude marketplace for shopping with merchants in India, names these tools, in alphabetical order:

- `add_to_cart`
- `apply_offer`
- `clear_cart`
- `complete_checkout`
- `create_checkout`
- `get_address`
- `get_offers`
- `get_order_status`
- `get_product_details`
- `remove_from_cart`
- `remove_offer`
- `search_products`
- `update_cart_item`
- `view_cart`

Going by their names, the 14 tools cover finding products, managing a cart, handling offers, and checking out and following an order, which matches Razorpay's stated range from product discovery to payments.